November 30, 2026 is the date on which one Claude model loses fast mode, the feature requested with `speed: "fast"`. Anthropic published the notice one month ahead, in a changelog entry dated October 30, 2026 and labeled Deprecated. The model concerned is Claude Opus 4.8, whose model identifier is `claude-opus-4-8`.